**`/fork` and agent view**

`/fork` does one of two things in Claude Code, depending on whether agent view is turned off. With agent view turned off, `/subtask` isn't available, and `/fork` starts the forked subagent, which is a subagent that inherits the entire conversation so far. In every other case, `/fork` copies the whole session into a new background session.